The ppt-template-creator skill in Anthropic's anthropics/financial-services repository marks one analysis task as critical: extracting precise placeholder positions, since these determine the content area boundaries. Its python-pptx code opens the template with `Presentation(template_path)`, loops over `prs.slide_layouts` and each `layout.placeholders`, and reads every placeholder's index, type, position and size.

```python
from pptx import Presentation

prs = Presentation(template_path)
for idx, layout in enumerate(prs.slide_layouts):
    for ph in layout.placeholders:
        try:
            ph_idx = ph.placeholder_format.idx
            ph_type = ph.placeholder_format.type
            left = ph.left / 914400
            top = ph.top / 914400
            width = ph.width / 914400
            height = ph.height / 914400
        except:
            pass
```